**How to choose a first AI agent project in financial services**

These steps follow the guidance in "Building AI agents for financial services," published by Anthropic on October 30, 2025.

**1. Understand what an agent is for.** Anthropic says agents tackle the "process completion problem." Financial workflows need more than information: they need actions taken across multiple systems to complete transactions and maintain compliance. Agents can bridge those gaps.

**2. Consider customer service.** The article calls it a natural starting point because the area has already proven successful. At the time of publication, multilingual virtual assistants were handling hundreds of millions of interactions annually. Customer service agents automate routine tasks such as balance inquiries and card replacements, which reduces wait times and delivers 24/7 responses.

**3. Study a customer-facing precedent.** Intuit TurboTax built a Claude-powered AI financial assistant that generates tax explanations for millions of customers. By Anthropic's account, these AI-powered experiences were rated higher by customers than the non-Claude experiences of the previous tax season.

**4. Prefer modern platforms.** For early agentic solutions, the recommendation is to integrate with platforms that offer APIs and standard protocols.

**5. Close any connectivity gap.** Where the agent cannot integrate directly with a system it needs, either build a custom connector, typically through APIs or MCP, or implement middleware to bridge the gap. Reaching legacy systems calls for middleware that translates between them and preserves transaction integrity and audit trails.